**Update Plugin (Claude API)**

Update Plugin is the Claude API endpoint that changes which stored version of an organization-owned Plugin is served to members. Rolling back to an earlier version is one use for it.

```
POST /v1/organizations/plugins/{plugin_id}
```

Calling it pins the served version. After pinning, later uploads through this API are still stored, but they no longer change what members are served. Pinning cannot currently be undone, either through the API or in claude.ai.